The `none` option of the `tool_choice` parameter in Claude's Messages API prevents Claude from calling any tools. Anthropic added it on February 27, 2025. A related rule was relaxed the same day: a request that includes `tool_use` and `tool_result` blocks is no longer required to provide any `tools`.